**I keep copying text between two Claude Code sessions, one on my laptop and one on my desktop. I assumed sessions can't talk to each other. Is that still true?**

That stopped being true with Claude Code 2.1.224, released August 7, 2026. It added cross-session `SendMessage`, which let Claude Code sessions message each other on any of your machines. The feature has two parts: `ListAgents` discovers the sessions, and `SendMessage` carries a message from one session to another.

Check your operating systems first, since the 2.1.224 release listed the feature for macOS and Linux. To confirm that a machine has 2.1.224 or later, run:

```
claude --version
```